# Decision guide: find where a Claude connector file transfer stopped

A file transfer between Claude and a tool on your remote MCP server (experimental extension `io.modelcontextprotocol/files`) involves your server and your storage. In an upload, Claude makes a first call, your server responds with an upload request, the file goes to a target (a storage URL with its headers), and a second call runs the tool. In a download, your tool returns a target and Claude fetches it with a `GET`.

**Does the tool result in Claude Code give a reason?** Start there, since Claude doesn't tell your server when it refuses a response. If the result gives no reason, find the last request in your server and storage logs.

* **No call reached the server.** Check the server's address against your Connectors Directory listing, and the tool's schema against the file argument format.
* **The first call arrived, and storage got no upload.** Check the URL's host against the requirements, an `include` target against its own rules, and your response against the upload request format.
* **Storage got the upload, and no second call came.** Examine the storage's response. It may have redirected, answered too late, or answered before it had the whole file.
* **You returned a download target, and storage got no `GET`.** Check the URL's host against the requirements, confirm that Claude Code isn't in plan mode, and compare the target with the rules for targets (and an `include` target with its rules).
* **Storage got the `GET`, and the download failed.** Compare the status, size, digest, and `ETag` with what Claude expects.
* **An error replaced your tool's result.** Look for a copy of the download URL outside its target, a header name listed twice, or a response over its limit.